**Q: If a connector isn't blocked, does Claude's Get Connector Request Block return an empty object?**

No, it returns `404`. `GET /v1/organizations/connector_request_blocks/{directory_connector_id}` retrieves the block that stops members from asking for a directory connector, and when your organization has not blocked that connector, the response is a `404`.

Check the request before reading every `404` as "not blocked." The same status comes back when the required header `anthropic-beta: ce-connectors-2026-09-16` is missing, and when the `organization_id` query parameter names an organization your key may not pass or one where the Connectors API is not available. The Connectors API is in beta for Claude Enterprise organizations only, not for Claude Platform (Claude Console) organizations or those with HIPAA readiness enabled.